# Worked example: a study plan for an agent project on Vertex AI

A developer plans to build an agent that uses Claude through Google Cloud's Vertex AI, calls several tools and connects to an MCP (Model Context Protocol) server. She turns to the Claude Academy course "Claude on Google Cloud" and reviews its eight modules: Accessing Claude with the API, Prompt evaluation, Prompt engineering techniques, Tool use with Claude, Retrieval Augmented Generation, Features of Claude, Model Context Protocol, and Agents and workflows. Three of them match her project directly.

**Tools.** From "Tool use with Claude" she takes the lessons on tool functions, tool schemas, handling message blocks and sending tool results. Since her agent needs several tools over several turns, she adds multi-turn conversations with tools and using multiple tools. The module also has lessons on the batch tool, tools for structured data, the text edit tool and the web search tool.

**MCP.** The "Model Context Protocol" module gives her MCP clients, defining tools with MCP, the server inspector and implementing a client. Its later lessons deal with defining resources, accessing resources, defining prompts, and prompts in the client.

**Overall structure.** She has not settled whether her project should be an agent or a workflow, so she marks the lesson "Workflows vs agents" in the "Agents and workflows" module. That module also presents three workflow types, namely parallelization, chaining and routing, along with agents and tools and environment inspection.

Her plan follows the course's own sequence, in which tool use is the fourth module, MCP the seventh and agents and workflows the eighth.